**Q: My connector comes with a bunch of tools and I only need two of them in this chat. Do I have to remove the whole connector to keep Claude away from the others?**

No, you can switch off individual tools. Open the "Search and tools" menu in Claude and disable any connector tools that aren't relevant to the current conversation or that you don't want Claude to be able to invoke. These tools come from the remote MCP (Model Context Protocol) server behind your custom connector, and some may create, modify or delete data in the connected app. If you're only asking Claude to look something up, for instance, you can disable the tools that make changes and leave the reading tools enabled.